**Q: I saw Novo Nordisk and Benchling named in the foreword to Anthropic's Claude Science guide. That means they're cited there as Claude Science users, correct?**

Not quite. The foreword of Anthropic's Claude Science product guide names Novo Nordisk, the Garvan Institute, and Benchling as examples of life sciences organizations that use the broader Claude product family. That family includes Claude Chat, Claude Cowork, Claude Code, Claude for Microsoft 365, the Claude Platform, and Claude Managed Agents, with Claude Science, Anthropic's beta application for life science research, sitting inside it. According to Anthropic, these organizations use the family for the document, regulatory, and enterprise work that surrounds the science. The foreword's statement concerns that surrounding work and the product family as a whole.